**Q: First week on this codebase. Some of our Claude API calls pass the string `user-profiles-billing-2026-10-01`, and nobody can tell me what it does. Is it a version number?**

That string is a beta header. On the Claude API, beta headers give access to experimental features and new model capabilities before they become part of the standard API. This one belongs to Linked billing, a beta feature that lets your customers pay for the Claude usage in your product through their own Claude organization.

You'll probably see it on only some calls because only requests that send the `billing_policy` field need it. Linked billing is a feature of Claude Platform OAuth, which is prerelease software, so its endpoints, parameters, and behavior can change during the beta.